Cache diagnostics is generally available (GA) on the first-party Claude API. A request opts in by including the `diagnostics` object, and no beta header is needed. Amazon Bedrock and Vertex AI do not support it. Its status on Claude Platform on AWS and Microsoft Foundry is unconfirmed, because the docs page lists neither platform, so test it there before relying on it.